`trigger_context` is a nested object in the example deployment run from the Claude API's beta Run Deployment Now endpoint (`POST /v1/deployments/{deployment_id}/run`). In that example its `type` is `"schedule"`, and it also carries a `scheduled_at` timestamp:

```json
"trigger_context": {
  "scheduled_at": "2019-12-27T18:11:19.117Z",
  "type": "schedule"
}
```

The timestamp above is a sample value from the example response.